Imagine an agent whose tools call a single internal API and work in a single project folder. Opening the whole network or mounting further directories only widens what a compromised tool execution could reach, and with unrestricted outbound traffic that includes arbitrary external hosts. For self-hosted sandboxes in Claude Managed Agents (beta), permit that one endpoint in your VPC and firewall rules and mount that one folder. The network half of this work is called network egress controls, and both halves are your responsibility.